**What does the finished 1099 list look like in the tax-season-organizer example? I want to know what I'd be handing my accountant.**

The sample prep list in the year-end 1099 worked example, from the tax-season-organizer skill in Anthropic's Small Business plugin, covers 2024 and carries the label "For review by your accountant · Not tax advice." It has five parts:

- A summary with counts, such as 5 candidates identified and 2 missing W-9 forms.
- A 1099-NEC candidates table with columns for payee, total paid, sources, W-9 status and notes.
- A missing W-9 action list naming the contractors who must supply the form before filing.
- A payment processor note about PayPal and its 1099-K form.
- A next-steps checklist for the accountant.

The sample is dated January 10, 2025.